**The `session.thread_status_*` events in Claude Managed Agents**

`session.thread_status_running`, `session.thread_status_idle`, `session.thread_status_rescheduled` and `session.thread_status_terminated` report status transitions of a thread in a Claude Managed Agents session. The idle variant carries a `stop_reason`. These events are mostly seen in multiagent sessions. They are not exclusive to them, however: the primary thread of a single-agent session also emits `session.thread_status_idle` when it pauses at a session budget.